A travel-itinerary agent that remembers each traveler's preferences gets picked up by a server and then goes quiet. The developer watches the session's events for an error and sees none.

On self-hosted workers for Claude Managed Agents (beta), this pattern points to a memory store mount failure. A memory store holds the agent's saved files, and the worker mounts it as a directory when it claims the session. If the mount fails, the worker writes the failure to its own log and fails the work item, the session's queue entry.

The session emits no error event. Shortly after the claim it sits `idle` with a `requires_action` stop reason. Read the worker's log on the host for the cause, such as `cannot create the memory store's folder` or `something already exists at the memory store's path`.